Marisol runs IT for a logistics company on Claude Enterprise. A new warehouse manager has been given the same role as the dispatch team, and she wants to see exactly what that role allows without piecing it together from coworkers' memories.

The Claude API answers this with the List RBAC Role Permissions endpoint. An RBAC Role (role-based access control) grants a set of permissions, and this endpoint lists them for one role. The role's ID goes in the `rbac_role_id` path parameter of a GET request:

```bash
curl https://api.anthropic.com/v1/organizations/rbac_roles/$RBAC_ROLE_ID/permissions \
    -H 'anthropic-version: 2026-10-21' \
    -H "Authorization: Bearer $ANTHROPIC_API_KEY"
```

The path is `/v1/organizations/rbac_roles/{rbac_role_id}/permissions`. Marisol can use it because of her company's plan: the RBAC Roles API is available to Claude Enterprise organizations only.